**Q: How do I give my Bedrock agent an IAM role in Terraform? I'm using the Anthropic provider.**

Set `execution_identity` on the `anthropic_beta_bedrock_agent` resource, which defines a Managed Agents agent on Amazon Bedrock. The block requires a nested `aws_role` attribute, and the role's ARN goes in its `role_arn` string, which has a maximum of 2048 characters.

```terraform
execution_identity = {
  aws_role = { role_arn = "arn:aws:iam::123456789012:role/my-agent-runner" }
}
```

The schema marks `role_arn` as optional, but Amazon Bedrock refuses a create-agent request that names no role, or an empty one, with a 400 error. A session of the agent can take this role when its create-session request names no role. Changing `execution_identity` destroys and re-creates the resource, since it cannot be updated in place.